When you cut down on permission prompts or leave Claude Code running unattended, limits on the files a session may change and the network destinations it may reach become most important. Isolation supplies those limits, and six options provide it. Two work on the host operating system without containers: the sandboxed Bash tool built into Claude Code, and the sandbox runtime (a beta research preview). The other four use a container or virtual machine: a dev container, a custom container, a virtual machine, and cloud sessions.